**I have a Claude plugin as a folder. Should I zip the folder or the files inside it, and where does it go?**

Either zip works, provided the archive holds one `.claude-plugin/plugin.json`. To upload it in claude.ai or the Claude desktop app:

1. Open the plugins page at claude.ai/customize/plugins.
2. Select **Add** (or **New**), then **Upload plugin**.
3. Choose your `.zip` or `.plugin` file and select **Upload**.

The plugin then shows up in your list of plugins. Anthropic's directory checks don't apply to uploads, so pick files only from sources you trust. On Team and Enterprise plans, if **Upload plugin** is missing from the menu, ask an Owner whether members can add their own plugins.